A quality engineer is reading the public listing for a third-party connector to her inspection database. The headline says it only reads data, yet further down the page a feature description mentions updating records. She is unsure which to believe.

The access ladder in the Claude for Manufacturing plugin settles it for Tier 2, the rung for community or third-party MCP servers: where listings contradict themselves, assume write. More broadly, a listing's "read-only" claim is not enforcement.

The check is worded "Read-only, enforced at the credential." In practice the server is given a read-only account on the target system, so the limit comes from the credential and does not rest on the listing's description. This is one of seven checks in the security review that a community MCP server gets, which is required because the server will see the customer's production data.